**How to set up the claude-for-legal law-student plugin and keep it tuned**

These steps apply to the law-student plugin in Anthropic's claude-for-legal GitHub repository.

**1. Connect a research tool first.** The citation guardrails rely on it. The plugin's legal research connectors include CourtListener, which offers U.S. court opinions, PACER dockets and citation verification, and Descrybe, which offers primary-law search, citation treatment and quoted-language verification. Citations pulled through either one are labeled with their source and are traceable. Skipping this step does not stop the plugin from working, but all citations will then be tagged `[verify]`, and the reviewer note above each deliverable will state that sources were not verified.

**2. Run the cold-start interview.** This is the first-run setup about you and your materials.

```
/law-student:cold-start-interview
```

**3. Pick a learning style.** Cold-start asks whether you want drill-me or explain-to-me. You are not locked in, because the style can be switched per session.

**4. Hand over existing outlines.** Case briefs and outlines are built in your format, so point cold-start at any outlines you already have.

**5. Know where your profile lives.** It is saved at `~/.claude/plugins/config/claude-for-legal/law-student/CLAUDE.md` and is preserved when the plugin updates. Every other file the plugin keeps goes in your working directory.

**6. Refine the profile as you study.** It is meant to improve with use. A skill will tell you when its output fell back on a default that you should tune. You then have three ways to make a change: re-run setup, edit the file directly, or tell a skill to record a new position.